**Q: My loop handles anything needing human input once `session.status_idle` fires. With MCP sign-in prompts on Bedrock Managed Agents it sometimes lags badly. What am I missing?**

`session.status_idle` is the wrong trigger here. In the beta Managed Agents API on Amazon Bedrock, it arrives only when every thread is idle, so one busy thread delays it while another waits on a person. Act on `agent.mcp_elicitation`, the event in which an MCP server asks a person to do something like sign in, as soon as it arrives.

The waiting thread also reports the wait. Its `session.thread_status_idle` event has `stop_reason.type` set to `requires_action`, and `stop_reason.event_ids` contains the id of the elicitation event.